An agent for a seed catalog business already uses the standard tools that its sandbox worker provides. The developer wants to add an order lookup and keep those tools, without starting a second process.

`EnvironmentWorker`, the SDK worker for Claude Managed Agents (beta) self-hosted sandboxes, handles both. It takes a `tools` factory, a function that returns the tools to serve. Return the built-in toolset together with the custom tool, which is the tool your own code implements. In Python, where `get_order_status` is an async function decorated with `@beta_async_tool`:

```python
from anthropic.lib.tools.agent_toolset import beta_agent_toolset_20260401

worker = EnvironmentWorker(
    client,
    environment_id=environment_id,
    environment_key=environment_key,
    workdir="/workspace",
    tools=lambda env: [*beta_agent_toolset_20260401(env), get_order_status],
)
```

The Go SDK names this factory `ToolsFunc`. Only Python, TypeScript and Go have `EnvironmentWorker`, and the tool must also be declared on the agent under the same name.